One question and no more is the limit on the onboarding demonstration of CAISey, CAIS's assistant, in Anthropic's Claude for Financial Advisors plugin. When CAISey suggests follow-up topics, Claude is instructed to leave them unasked. No identity request goes with the single question either, since no household appears in it. That question is the interval fund example, which asks what an interval fund is and how its repurchase windows work.